Finding out which workspaces a given service account has in a Claude API organization takes one `GET` request, provided the caller holds an OAuth access token with the `org:admin` scope. Admin API keys are refused for this call.

```
GET /v1/organizations/service_accounts/{service_account_id}/workspaces
```

The beta API reference names this endpoint List Workspaces For Service Account.